**Why a crashing custom tool doesn't end an Agent SDK query**

A developer might expect a function that throws in the middle of an agent run to bring the whole query down. With custom tools in the Claude Agent SDK, in both Python and TypeScript, the agent loop keeps going. The exception is intercepted and handed back as an error result by the SDK's in-process MCP server, the component that custom tools are registered through. Error handling inside a tool handler is therefore a choice about wording: it controls the message that reaches Claude, since the query survives either way.